**Judging instructional design in K-12 outputs**

Whether a generated lesson is well designed as instruction depends, in the k12-teacher-skills rubrics from Anthropic and Learning Commons, on six things: how it aligns to standards, how it makes prerequisite and forward connections, whether its instructional model is appropriate, what discourse structures it uses, how it attends to student struggle, and which visual or representational choices it makes. Criteria on these points have the most direct grounding in curriculum research and learning science, according to the evals README, and they form the Pedagogy (P) bucket.